**Allowed hosts**, in the **Edit connection** dialog, is where an admin fixes the Claude Tag HTTP 403 that says a credential's "allowed hosts include its own token endpoint". For the affected authorization server connection, set the field to only the APIs Claude calls with the returned token, such as `api.example.com`, and leave out any wildcard that covers the token endpoint's host. If the API and the token endpoint share one host, use a different host for one of them, or remove the server and connect it again with **Allowed API paths** listed.